Whether Anthropic still reverts an automatically raised per-user spend limit depends on what is written to it beforehand. Rewriting the identical amount changes nothing, so the raise stays and the revert still happens. Writing any different amount, in claude.ai or via the API, cancels both permanently, and restoring the raised figure afterwards does not bring them back. A new raise can still begin on that limit through an automatic approval in a later period. Terraform users see a cancelled raise as `null` in `auto_raise`, an attribute of the Anthropic provider's `anthropic_beta_spend_limit` resource.